Of the two valid positions for a summary block in Claude API on-demand compaction (beta `compact-2026-09-04`), one lets tooling inspect the turns that follow. Sending the `compaction` block as a standalone `assistant` message allows those kept turns to be checked; folding it into the first kept message as the leading content block, although accepted by the API, leaves them unchecked. The tool in question is `prefix_diff.py`, a script for preserved-thinking migration, which compares against the earlier request using as its anchor a kept thinking block that both requests carry.